Misplaced text on a filled PDF form is diagnosed according to how the field positions were obtained. If some were estimated visually and converted, as in the Hybrid Approach, those conversions need to be correct. If all came from page images under Approach B, the image dimensions should match and the pixel coordinates should be accurate. If they came from structure extraction under Approach A, they should be the PDF coordinates from form_structure.json, used with `pdf_width`/`pdf_height`. These three checks for non-fillable forms appear in the verification step of FORMS.md, in the anthropics/skills pdf skill.